"Free Up Cowork Disk Space" is a menu option that Claude Desktop v1.11847.5 (2026-06-09) added under Help > Troubleshooting. Alongside this manual option, the release gave Cowork an automatic cleanup: when its workspace disk ran low, Cowork removed caches and old temporary files on its own.